Without the ability to resend earlier messages, a continue request has no way to shift a cache marker forward or delete it. That is the situation on Claude message threads (beta, header `message-threads-2026-08-12`), where the Messages API stores the conversation and every breakpoint stays where it was first sent. Your own history may therefore collect markers on many old messages. When the conversation is replayed as a new thread, remove them from the earlier messages and leave one on the final block. The markers meant here are `cache_control` breakpoints that you set on message blocks.